Unit tests for a sports-statistics chatbot assert that an event from Claude Managed Agents (beta) is an agent message. After the project adopts Java SDK v3 for Claude API version `2026-10-21`, those assertions no longer compile, since the accessor they called is missing.

For a required field that holds only one value, v3 removes both the enum and `type()`. The accessor to call is `_type()`, which returns a `com.anthropic.core.JsonValue`, and the comparison target is a `JsonValue` built from the string:

```java
// Before
if (message.type().equals(BetaManagedAgentsAgentMessageEvent.Type.AGENT_MESSAGE)) {}

// After
if (message._type().equals(JsonValue.from("agent.message"))) {}
```

Where the code's real goal is to learn which variant a union holds, no rewrite is needed. The union's `is*()` and `as*()` methods and its visitor work as they did and remain the way to separate variants.